A recruiter on Claude's Team plan confirms every interview invitation that Claude sends and would like to stop.

With the Microsoft 365 connector on Team and Enterprise plans, Claude asks each time before using tools that send email or Teams messages, change calendar events or set automatic replies. There are two exceptions: the admin set that tool to Always allow on or after November 9, 2026, or the organization added the connector for the first time after November 9, 2026. In either case, the recruiter can choose Always allow for the tool if the admin allows it, so her first step is to ask the admin. An Always allow choice she made earlier can take effect right away, and Claude can stop asking.

Neither exception applies in organizations that have enabled HIPAA. "Automatically approve" mode and some scheduled tasks differ: an admin's Always allow can let Claude act there without asking anyone.